**Which beta header do self-hosted workers need?**

The required value is `managed-agents-2026-04-01`. Self-hosted workers are part of Claude Managed Agents: they claim queued sessions and run the tool calls in sandboxes that you host. The feature is in beta on the Claude API and on Claude Platform on AWS, and this is the one beta header listed as required for it.

The header name refers to Managed Agents and doesn't mention workers or self-hosting, so don't search for a worker-specific value. Copy the string exactly, including the date at the end:

```text
managed-agents-2026-04-01
```